**`status.healthy` is `false`: the three steps**

`status.healthy` set to `false` in the Claude Admin API response for a customer-owned storage bucket (`GET /v1/organizations/external_storage/{external_storage_id}`, header `anthropic-beta: efs-2026-10-01`) calls for this sequence:

1. Tell your Anthropic account team at once, one time per failure. Sealed Safety Data, a kind of data that such buckets receive, might be lost if it doesn't reach the bucket.
2. Work on fixing the bucket.
3. Fetch the bucket again about a day after `status.last_checked_at`. If the value is still `false`, go back to step 2.